**Hi all! First time offering EFS to customers, and we're doing it through Amazon Bedrock. I've got a bucket and a key ready. Do I hand them to Anthropic the way Claude Platform customers set up storage?**

No. A platform offering Enterprise Frontier Safeguards (EFS) on Amazon Bedrock sets up storage through AWS, which replaces the Claude Platform storage setup. EFS keeps retained prompts and responses in customer-controlled storage, and you save the bucket and key on each end customer's Bedrock project, not on your account:

```bash
aws bedrock put-project-data-retention-storage \
  --project-identifier "$PROJECT_ID" \
  --model-provider anthropic \
  --storage-destination customer_managed \
  --storage-configuration "kmsKeyArn=arn:aws:kms:us-east-1:111122223333:key/1234abcd-12ab-34cd-56ef-1234567890ab,s3BucketArn=arn:aws:s3:::amzn-s3-demo-bucket,s3BucketOwner=111122223333" \
  --region us-east-1
```

The configuration takes the key's ARN, the bucket's ARN and the ID of the account that owns the bucket. A `ConflictException` means Anthropic's approval hasn't reached AWS yet, so try again in a few minutes.